An identity administrator at a university sees departments adopting agents from several different platforms. She dreads configuring each MCP server to trust every one of those platforms individually.

Workload Authorization Grant (WAG), an open standard built on OAuth for giving agents a traceable identity and scoped access, has a role that solves this. Identity providers (IdPs) sit between agents and MCP servers, so a server only needs to trust a company's identity provider rather than every agent platform separately. Which provider she uses matters, because support was uneven at launch. As of December 8, 2026, Defakto, an agentic IdP, supported WAG, while Okta was building support. Engineers from both Defakto and Okta are among the co-authors of the proposed IETF draft for WAG.